**Q: I'm fairly new to running Claude in production. My team already has an observability platform that we like and check every day. Am I right that we can see our Claude requests there, rather than moving to some other tool?**

Yes, that is right. OpenTelemetry for the Claude Platform lets developers trace Claude requests in the observability platform they already use. Anthropic announced the feature as generally available and gave exactly that as its purpose. The condition is compatibility: Anthropic says the tracing works with any OpenTelemetry-compatible tool, so check that your team's platform supports OpenTelemetry. If it does, you can trace your Claude requests there without switching platforms.